A grant-writing service built a small viewer that jumps to the few steps of an agent run nearest a flagged message, then offers a "reviewed, delete run" button. The agent runs on Claude Managed Agents, and the flag arrived as a Safety Case, the report that Enterprise Frontier Safeguards (beta) gives your team to investigate.

Both shortcuts need changing. A session's events are not a complete record of Claude's input and output, so the flagged content might not be among them. The viewer should show the whole session, including each thread's events if there are threads, and the reviewer should read all of it.

The button is the second problem. Deleting a session permanently deletes its events, and Anthropic recommends keeping the session until you respond. The developer can leave deletion disabled until the Safety Case has been answered.